**Q: What Python packages does the riv2025-long-horizon-coding-agent-demo depend on, and what is each for?**

The `requirements.txt` of the archived anthropics/riv2025-long-horizon-coding-agent-demo repository includes these entries:

```
claude-agent-sdk>=0.1.6      # Core: runs Claude agent sessions
boto3>=1.28.0                # AWS SDK (CloudWatch, SSM, Secrets Manager)
PyGithub>=2.8.1              # GitHub issue/PR management
opentelemetry-api>=1.20.0    # OTEL trace propagation
aws-opentelemetry-distro     # AWS ADOT for CloudWatch delivery
```

`claude-agent-sdk` is the core dependency, because it runs the Claude agent sessions. `boto3` is the AWS SDK, used for CloudWatch, SSM and Secrets Manager, and `PyGithub` manages GitHub issues and pull requests. The two OpenTelemetry packages cover trace propagation and delivery to CloudWatch through AWS Distro for OpenTelemetry (ADOT). The file also lists `python-dotenv>=1.0.0` and `diagrams>=0.23.0`, the latter for architecture diagrams.